Rewording a prompt will not help when claude-fable-5 or another Claude model cannot make out tiny type on a chart or tell two nearly touching lines apart. The cause is that the image is viewed a single time at a fixed effective resolution, and anything too small at that scale stays illegible. Getting the detail back takes a new, magnified view of the region, which is what the developer-built zoom tool in the Claude Cookbook supplies.